**Q: Two Claude Code sessions are open. What's the quickest way to have one pass a message to the other?**

Mention the other session with `@`. Claude Code 2.1.232 (August 13, 2026) added the ability to type `@` in the prompt and name another Claude session. Claude then uses `SendMessage`, its tool for messaging between sessions, to reach that session directly.

Addressing got simpler in the same release. Before it, `SendMessage` asked to confirm with a ref first when it was given a bare name. With 2.1.232 it began delivering straight away, on one condition: the bare name has to match exactly one live session, and the match has to be exact.